With a few hours left at a hackathon, a PHP team building a digital greeting-card maker wants the smallest possible proof that Claude's verse can appear piece by piece instead of all at once.

Streaming in the Anthropic PHP SDK does this. `createStream` returns a stream of events, and a `foreach` loop prints the text fragments as they come. The following program needs SDK v0.5.0 or later, because it uses named arguments, and `$client` is the SDK client:

```php
use Anthropic\Messages\RawContentBlockDeltaEvent;
use Anthropic\Messages\TextDelta;

$stream = $client->messages->createStream(
    model: 'claude-opus-5-6',
    maxTokens: 64000,
    messages: [
        ['role' => 'user', 'content' => 'Write a haiku'],
    ],
);

foreach ($stream as $event) {
    if ($event instanceof RawContentBlockDeltaEvent && $event->delta instanceof TextDelta) {
        echo $event->delta->text;
    }
}
```

The condition selects the events that carry a text fragment, and `$event->delta->text` holds that fragment.